**Self-issued and copied tunnel certificates**

How a server certificate got onto a Claude Enterprise MCP tunnel install determines how it is replaced. A certificate you issued is yours to renew. A certificate copied onto an added Docker Compose host is replaced by another copy from the first host, after renewing it on the first host if it is due there too; renewing on the added host is not allowed. Both cases bypass the renewal steps of the setup component.